**Q: I just inherited admin duties for our Claude Enterprise account. What does a "custom role" actually control?**

On the Claude Enterprise plan, a custom role defines which features your members can access. Each role is a bundle of permissions, and each permission grants or restricts a specific capability, such as chat, Claude Cowork, unified Claude, Claude Code, or web search.

A role also covers the connectors your organization has added, such as Slack or Google Drive. You could build an engineering role that includes Claude Code and a separate support role that leaves it out but includes the Slack connector. Keep in mind that these permissions only apply to members whose role is set to "Custom."